A hospital's facilities planner, Ingrid, wants an interactive tool in which colleagues can explore bed-occupancy data through a custom visualization. Her organization keeps that data in Databricks, and she would like the tool to run on the same platform.

For this, the Databricks plugin for Claude offers the `databricks-apps` skill, which is for building apps on the Databricks Apps platform. Its description says to use it when the request is to create data apps, analytics tools, or custom interactive visualizations. Ingrid's tool fits the second and third of those.

Wording matters here. The skill's description notes that a plain "create a dashboard" request points to managed AI/BI (Lakeview) instead. Since Ingrid wants a custom interactive visualization, she describes it that way when she asks Claude.